After marking a long product catalog for reuse, a developer of a furniture store chatbot can't tell whether Claude is reusing it. She has been timing requests from her Rust service with a stopwatch wrapper and guessing from the numbers.

The Claude API reports prompt caching activity in the response itself. In the beta Rust SDK, each message has a `usage` field, and `message.usage.cache_read_input_tokens` gives the number of tokens read from the prompt cache. Logging that value gives her a direct count for each request. The code below marks the system prompt for caching, sends the request and prints the figure with `{:?}`. The variable `catalog` holds her text, and `client` and `params` are her SDK client and request params.

```rust
use anthropic::types::messages::{CacheControl, TextBlockParam};

let system = TextBlockParam::new(catalog).cache_control(CacheControl::ephemeral());
let message = client.messages().create(params.system([system])).await?;
println!("Read from cache: {:?}", message.usage.cache_read_input_tokens);
```